**If someone attaches a screenshot of a document, will our prompt check see what's in it?**

No. With Inference hooks, the Claude Enterprise feature that sends prompts to your AI security server for an allow or deny verdict, a prompt frame (what the server receives for a prompt check) can contain an attachment's metadata and the text extracted from it. It has no raw file bytes and no raw image bytes. Image-only content, such as that screenshot, isn't inspected by prompt checks.

A related limit affects documents: the transcript your server gets might include only the portions of a document that Claude reads as text.